Every Monday, a script at a film post-production house emails supervisors the build of each Claude add-on that editors are using. It reports the newest build, and one week an editor replies that she still has the old one.

A plugin in the Claude Enterprise Plugins API has two version pointers. `latest_version_id` names the newest version, while `served_version_id` names the one that members receive. The email should use the second, shown here with the Python SDK:

```python
client = anthropic.Anthropic()

for plugin in client.organization.plugins.list(owner_type="organization", limit=20):
    print(plugin.name, plugin.served_version_id, plugin.latest_version_id)
```

The mistake is easy to miss because `served_version_pinned` is `false` by default, and an unpinned plugin's served version normally follows the newest one. The values differ while a stored version waits for its content scan. They also differ when a plugin is pinned and a newer version has been stored but not chosen.